# Two IAM actions that govern the Compliance API on Claude Platform on AWS

On Claude Platform on AWS, Compliance API access rests on AWS IAM permissions, and two actions are easy to confuse.

`UpdateComplianceSettings` controls enablement. The IAM principal must hold it on `Resource: "*"`. There are two ways to turn the API on, and the permission is required for both. In the first, a user with the Admin role opens the Claude Console and turns on the **Compliance API** toggle on the Compliance page. In the second, the principal calls Update Compliance Settings with AWS credentials.

`ListComplianceActivities` controls reading. Whichever principal calls the Activity Feed with AWS credentials needs this action. If an administrator enables the API and a scheduled job reads the feed under a different principal, check each principal for the action that its task requires.

Setup ends at enablement, with no Admin API key and no Compliance Access Key to create. The Compliance Access Key is the broad Compliance API credential: it reaches chats, files, projects, sessions in apps such as Cowork and Claude Code, users, and organization metadata and settings, and it works with every endpoint except parts of the Safety Cases API. Only organizations that are part of a Claude Enterprise tenant can provision one.

The AWS path is one of four ways to authenticate to the Activity Feed:

- Claude Platform on AWS uses AWS credentials with `ListComplianceActivities`.
- Claude Enterprise uses a Compliance Access Key.
- A standalone Claude Console organization on the Claude API uses a Console Admin API key.
- Claude Models on Google Cloud (Anthropic managed) uses Google Cloud credentials.